**Q: Triggering a Claude Code routine uses the routine's own token, not an API key. Doesn't that put it outside the `limited` sandbox rules?**

It doesn't, because the routine's token counts as the key. In Claude Managed Agents (beta), a request from a `limited` cloud sandbox that triggers a Claude Code routine fails with 403 when that token belongs to an organization other than the session's. The error applies even if you trust that organization.

This restriction reaches sandboxes in stages from December 14, 2026. A trigger that uses another organization's routine token may go through before the rollout gets to your sandbox, but it should be moved out regardless.